**Connecting a tool call to the API response behind it**

To learn which API response led to a given tool permission decision in Claude Code, join the decision event to the API events on a shared ID. This works from v2.1.310, and it also covers calls made by Code Mode code, where the ID belongs to the response that contained the code. Expect it to be missing if that response carried no request ID, or if neither the call nor its code came from an API response. The join key is the `request_id` attribute of the `claude_code.tool_decision` OpenTelemetry event.